**Race condition: I ran Claude's tool batch with `Promise.all`, and `get_invoice` failed because `create_invoice` hadn't finished. Do I need my own retry logic?**

You can simply report the failure. When you run a batch of Claude Messages API tool calls in parallel and one fails because its prerequisite hadn't completed, return a `tool_result` with `is_error: true` and the natural error message. Claude will reissue the call on the next turn.

```json
{
  "type": "tool_result",
  "tool_use_id": "toolu_02",
  "is_error": true,
  "content": "Invoice not found."
}
```

Put this block in the same user message as the successful `create_invoice` result. If such dependencies are frequent, running the batch sequentially is also valid. Parallel execution isn't an option for the computer use and browser use tools, whose batches must run in order and stop at the first failure.